The `/seo-audit` skill in Anthropic's marketing plugin tells Claude to open its audit with an executive summary of 3-5 sentences on the site's overall SEO (search engine optimization) health. The summary highlights the site's biggest strength and the top 3 priorities that will have the most impact. It also gives an overall assessment, which is one of strong foundation, needs work, or critical issues.